**Exposing annotated Java methods as MCP tools with Spring AI**

Methods marked with Spring AI's `@Tool` annotation have to become callbacks that a Model Context Protocol (MCP) server can run. The Java weather example does this with a `ToolCallbackProvider` bean, placed in its `@SpringBootApplication` class `McpServerApplication`, that receives the `WeatherService` object containing those methods:

```java
@Bean
public ToolCallbackProvider weatherTools(WeatherService weatherService) {
	return MethodToolCallbackProvider.builder().toolObjects(weatherService).build();
}
```

The builder takes the service through `toolObjects(...)`, and the class that performs the conversion is `MethodToolCallbackProvider`. The example speaks protocol version 2025-11-25, which leaves out any client limited to 2026-07-28.